A platform engineer works through an SSH session on a build server. She took over a colleague's pull request, finished the last fixes with Claude, and now wants it to merge on its own. The pull request still lists the colleague as author.

**Merge when ready** in Claude Desktop's Code tab turns on GitHub's auto-merge, but SSH and WSL sessions have a condition. In those sessions, the option can be turned on for pull requests on github.com that list your own account as the author. Her colleague's pull request doesn't meet that condition, so she turns on auto-merge on GitHub itself.

For pull requests she authored on github.com, she can use the **⋯** menu beside the title in the **Changes** card and pick **Merge when ready**, provided the repository allows auto-merge.